A law librarian fields three requests in one morning: the full text of a named opinion, a summary of what the California Evidence Code says about hearsay, and a search string built with boolean connectors. She considers passing them to Claude through the CoCounsel Legal plugin. Its `cocounsel-legal:deep-research` skill would redirect all three to the same place, the traditional search box on Westlaw.

The skill lists each as outside the fit of Westlaw Deep Research: retrieving the full text of a specific document; summarizing what a specific statute, regulation, or treatise says on its own; and Terms and Connectors (boolean) search queries. The phrase "on its own" matters, because a question about how a statute is being interpreted and applied is one the skill does accept.